Sales reps at Renée's software company link their Zoom accounts to an internal call-logging tool. When a rep's access has been withdrawn, the tool just shows an error. Renée wants it to clean up and lead the rep back in.

The Zoom plugin's OAuth token lifecycle guide, in Anthropic's knowledge-work-plugins repository, lists handling revocation gracefully as a best practice. Zoom error 4741, "Token has been revoked", means the token was explicitly revoked and the user must re-authorize. The guide's example takes three steps: check for that code, delete the user's stored tokens, and redirect the user to authorize again.

```javascript
if (error.code === 4741) {
  await deleteUserTokens(userId);
  res.redirect('/auth'); // Re-authorize
}
```

Revoked access and refresh tokens become invalid immediately, so the stored copies no longer work. In the example, `/auth` is the route where re-authorization starts.